Before a team-built Claude skill goes out to the whole organization, or gets bundled into a plugin alongside other skills and connectors, it should pass a standard set of checks. Claude can run those checks, since a skill is a set of task instructions and the audit can be written as one. The organization builds this tool for itself and uses it ahead of approval. Anthropic's name for the recommended tool is a skill-audit skill.